Three users of Olumide's open-source Claude Code plugin wrote the same setting three ways: one bare, one in double quotation marks, one in single ones. His bash script treats them as different text, and two of the users have filed bugs.

YAML, the format of the frontmatter block between the `---` lines in `.claude/plugin-name.local.md`, treats `value`, `"value"` and `'value'` as equivalent. A parser built on grep and sed therefore has to remove surrounding quotes itself. The plugin-settings parsing guide in the plugin-dev toolkit (anthropics/claude-plugins-official) chains two `sed` steps: `sed 's/^"\(.*\)"$/\1/'` strips double quotes, and `sed "s/^'\\(.*\\)'$/\\1/"` strips single quotes. With the frontmatter stored in `FRONTMATTER`, the full line is:

```bash
VALUE=$(echo "$FRONTMATTER" | grep '^field:' | sed 's/field: *//' | sed 's/^"\(.*\)"$/\1/' | sed "s/^'\\(.*\\)'$/\\1/")
```